To get three bolder takes on an existing experiment, a scientist can let Claude select the experiment and request one version each for altitude (the larger outcome), depth (greater thoroughness) and range (other fields' methods). The request opens with "Pick one of my experiments from my folder and walk me through how I can think more ambitiously here." It is entered in the course chat as the "Think more ambitiously" exercise of AI Fluency for Scientists, Claude Academy's beta course.